**No prompt for connector tools you already allowed**

Running without a prompt became the behavior for connector tools a user has allowed before, under specific conditions. The app is Claude Desktop, it is used with an organization's own provider or server, and the tool call occurs in a plan that Claude itself starts. In that situation the tool runs after an automatic check and the user isn't asked again. The change arrived on January 5, 2027 in Claude Code 2.1.359, as an improvement to auto mode, whose check precedes the call.